**Can I just save downloads under their original names?**

*I'm downloading files Claude created, using the Files API in the Anthropic Rust SDK. My plan was to pass each file's own name to `save_to`. I figured it would refuse if something with that name already existed. Fine?*

That assumption is wrong: `save_to(path)` overwrites whatever is at `path`. If you feed it the file's own name, that name decides what gets replaced, and an existing file at the same location would be lost. Choose the path yourself:

```rust
let path = "downloads/summary-output.pdf";
client.files().download(file_id).await?.save_to(path).await?;
```

Here `file_id` is the ID of the file Claude created, and `path` is a destination your code picked, one you know is safe to write over.